A workspace, an AWS account, a Google Cloud project and a subscription are the four units that retention coverage can attach to when you serve Claude to your customers. The workspace is the unit on Claude Platform, Claude Platform on AWS and Claude Models on Google Cloud (Anthropic managed). Amazon Bedrock uses the entire AWS account. With Claude Models on Google Cloud (Google managed), coverage can reach a full project, and with Microsoft Foundry it can reach the full subscription. These units define the scope of zero data retention (ZDR) for end customers.